`workspace_name` is the field of the Claude API's `FederationRuleWorkspace` object that holds a workspace's display name. The object describes a workload identity federation rule enabled for a workspace, and the field's type is string or null. It is populated when listing, but it is null in the response of the enable call, Add Federation Rule Workspace (`POST /v1/organizations/federation_rules/{federation_rule_id}/workspaces`).